**Rewording didn't help: what comes next**

Rephrasing a prompt is one way to deal with a declined Claude API request, and sometimes the new wording is refused just like the old. At that point it is time to ask for help. Contact support, using the guide at https://support.claude.com/en/articles/9015913-how-to-get-support, and make sure that the message contains the request ID.